Turning NPS survey scores and written comments into a reviewable draft for leadership is one workflow that Thomson Reuters CTO Joel Hron described to Anthropic. The inputs are an Excel file and a prompt like "Compare performance across quarters, identify major themes in the comments, highlight what is changing, and draft a summary for a leadership readout." What comes back is a structured analysis with a draft narrative, which can become a presentation or memo only after people check the figures and rework the text. The tool producing that draft is Anthropic's Cowork.